**One teammate works mostly in Claude Code, and another wants a GitHub Actions job. Does Anthropic's `ant` command-line tool need a person typing at it?**

It doesn't. The `ant` CLI runs in scripts and automation as well as interactively, and Claude Code can use it too.

Confirmation prompts need some care. `ant apply` (CLI 1.30.0 or later), which syncs Claude API resources with repository files, normally asks you to approve its plan. With no terminal it prints the plan and stops, so pass a flag:

```bash
ant apply --dry-run .   # pull requests: print the plan only
ant apply --yes .       # after merge: apply without asking
```

Include the directory, because a bare `ant apply --yes` skips newly added files. `--dry-run` exits 0 even when the plan is blocked, so its exit code can't serve as a pass/fail check.